Every Sunday night, the backend of a home-brewing log wants fresh proof of who each brewer is, at an hour when nobody is around to click a login button. The developer's stopgap is to email people a link asking them to log in again.

Signing in with Claude, a beta feature of Claude Platform, covers this with a sign-in connection. The connection is the record of a lasting link between an OAuth app and one user's Claude account. Once the brewer has signed in with Claude and approved offline access, the app can obtain new ID tokens without another sign-in.

The link isn't permanent. Either side can end it by unlinking the app: the developer can do so, and so can the brewer. Beta endpoints, parameters, and behavior can change.